**Writing a catch-up script for missed Anthropic org webhook events. What comes first, and how do I read the user profile results?**

Begin every run by confirming that the endpoint's `state` is `enabled`. After that, check the resources behind each group of events you use: user profiles, encryption keys, or customer-owned storage.

For user profiles, list them by enforcement status. An enforcement action is Anthropic restricting or banning a profile, and any profile that doesn't appear in those lists has no open action. Organization webhooks are in beta on the Claude API, and delivery of the two user profile events isn't live: Anthropic doesn't send them, although you can register endpoints for them.